Five practices prevent the leading mistakes in a discounted cash flow (DCF) workbook. Fixing every row position before writing formulas keeps references from going off. Commenting cells at creation avoids missing comments. Filling each sensitivity cell with a full DCF recalculation replaces simplified approximations. Checking that IF formulas draw on the right Bear, Base or Bull scenario block stops wrong scenario references. Adding section borders gives the model a client-ready look. These pairings, in this order, form the top 5 errors summary of Anthropic's dcf-model skill in the anthropics/financial-services repository.